A data-pipeline agent changes models partway through a run of tool calls, passing work from Claude Opus 5.5 to Claude Sonnet 5.5. At each handoff it appends new instructions to the conversation, but Sonnet 5.5 sometimes carries on as though they weren't there.

An appended `role: "system"` message is the usual way to give per-model instructions on the Claude API without disturbing earlier `thinking` blocks. Inside a tool loop, however, Claude Sonnet 5.5 can ignore such messages. For a route that switches there, place every model's instructions in the shared top-level `system` prompt, each part labeled:

```
Instructions for Claude Opus 5.5: plan the migration steps.
Instructions for Claude Sonnet 5.5: run the steps and report results.
```

Both models receive this same text, so the prefix check, which tests that the conversation before a thinking block is unchanged, finds no difference in `system`.